Counterparty context is one of the checks that the vendor-agreement-review skill, in Anthropic's claude-for-legal commercial-legal plugin, runs before a review is delivered. The counterparty is the vendor on the other side of the agreement. The checklist item reads "Counterparty context considered (BigCo vs. startup — affects what's worth fighting over)", so Claude confirms that the review took account of what kind of company the team is dealing with.